A greeting-card agent writes lines such as "Happy birthday!" into tab-separated files through shell commands. It behaved during a local experiment, where the developer set shell variables by hand, and he now wants the same behavior in a custom sandbox image for self-hosted Claude Managed Agents workers. The settings go into the Dockerfile, ahead of any `USER` line:

```dockerfile
ENV histchars=
RUN printf '\nset disable-completion on\n' >> /etc/inputrc
ENV INPUTRC=/etc/inputrc TERMINFO=/etc/terminfo HISTFILE=/dev/null
RUN test -r /etc/terminfo/d/dumb
```

They let the worker's `bash` tool run commands as the agent wrote them. An empty `histchars` stops `!` from referring to command history, disabled completion keeps tab characters intact, and `HISTFILE=/dev/null` means no history file is read or written. The `/etc/terminfo` path fits Alpine with `bash` installed. Other bases, such as Debian or Ubuntu, need `/lib/terminfo` or `/usr/share/terminfo`, whichever holds `d/dumb`, in both places.